Claude Desktop holds off connecting to a gateway until the user chooses Allow, if a bootstrap (configuration) server delivered the gateway's address and the bootstrap URL was not set through device management. The question comes once at launch and returns if the address later changes. It began in third-party (3P) deployments with v1.28929.0 on 2026-08-11, and existing installs saw it the first time they started that version. The address in question is `inferenceGatewayBaseUrl`. Administrators can pre-accept it for all users with `trustBootstrapDelivery` set to `true`, in either a local configuration file or the device-management profile.